After 14,000 steps of Pokémon, one model held three gym badges, 10 files sorted into directories and a learnings file distilled from its own failures. Another had 31 files, two of them near-duplicates about caterpillar Pokémon, and had not left the second town. The first was Opus 4.6. The second was Sonnet 3.5, which recorded what non-player characters said as though keeping a transcript. Anthropic reported the comparison in its April 2026 agent harness article, where both models were saving context to files in what it calls a memory folder.